A prompt cache hit in the Claude API depends on the request prefix matching a recent request byte for byte. A developer who wants to give Claude a new system-level instruction and still get that hit needs to leave the cached turns untouched. Adding the instruction after them does this: with prompt caching on, even the request carrying the new text loads the earlier history from cache. The mechanism is the mid-conversation system message, `{"role": "system"}` in `messages`, on supporting models such as Claude Opus 5.6.